A ski resort's app rewrites raw snow reports in a friendly voice, sending the same 600-token style guide with every request. On Claude Sonnet 5, the developer turned on reuse of that fixed text, but the guide was too short to qualify.

The reuse feature is prompt caching, and it has a minimum cacheable prompt length. On Claude Sonnet 5 the minimum is 1,024 tokens. On Claude Opus 5.6 it is 512 tokens, so a 600-token guide clears it, and shorter prompts like this one can be cached with no code change.

Apps migrating from Claude Opus 4.8, 4.7, 4.6, 4.5 or 4.1 also see the minimum drop to 512 tokens. The minimum still exists, though: if the resort trims its guide to 400 tokens, the prompt falls below the Claude Opus 5.6 threshold.